**Dreams: model support added August 1, 2026**

Dreams, a Claude Platform feature, extended its list of supported models on August 1, 2026, by adding Claude Opus 5 (`claude-opus-5`). At that date Dreams was at the research preview stage. Claude Opus 5 had launched on July 24, 2026, so its support in Dreams followed the model's release by eight days.